**How to join an external Zoom meeting with an OBF token**

These steps follow the bot-authentication reference in the Zoom plugin for Claude (anthropics/knowledge-work-plugins) and its post-February 2026 flow for Meeting SDK bots in external meetings. An OBF (On-Behalf-Of) token ties the bot to a user who is present in the meeting.

1. **Find the user's meeting.** Your app must map users to their meetings, either with the Zoom Meetings API (`GET /users/{userId}/meetings`) or by parsing invites from Google Calendar or Outlook.

2. **Generate the JWT signature.** It authenticates your app to the Meeting SDK and is required on every join.

3. **Request the OBF token.** Obtain an OAuth access token the same way as for a ZAK (Zoom Access Key) token, with the scope `user:read:token`, then call:

```bash
curl -X GET "https://api.zoom.us/v2/users/me/token?type=onbehalf&meeting_id={meeting_id}" \
  -H "Authorization: Bearer {access_token}"
```

The response is JSON, and the credential is in its `token` field.

4. **Wait for the authorizing user.** Implement retry logic so that the bot keeps trying until that user has joined.

5. **Join.** In the Web SDK, pass the token as `obfToken`:

```javascript
ZoomMtg.join({
  signature: signature,      // JWT signature (always required)
  sdkKey: clientId,
  meetingNumber: meetingNumber,
  passWord: password,
  userName: "Meeting Bot",
  obfToken: obfToken,        // OBF token (NOT zak)
  success: (success) => console.log('Joined'),
  error: (error) => console.error(error)
});
```

Leave the `zak` field out of this call. `zak` and `obfToken` are mutually exclusive, so a join uses only one of them.